Claude Design and Claude in Chrome are two tools Anthropic presents to US K-12 teachers in Claude for Teachers. With Claude Design, a teacher describes a handout, slide deck or worksheet, Claude builds a design draft, and the teacher edits and shares what is right for the class. With Claude in Chrome, Claude reads web pages in Chrome, pulls the information needed and compiles it, so research happens without copying and pasting.